A paralegal wants to check that her contract-summary skill does its job on a sample PDF. She knows what a good result looks like but has to write it down in a form that can be tested.

The skill-creator plugin in anthropics/claude-plugins-official stores such a test as one entry in the `evals` array of `evals.json`. An entry has five fields. `id` is a unique integer, and `prompt` is the task to execute. `expected_output` is a human-readable description of success. `files` is optional and lists input file paths relative to the skill root, which is where her PDF's path goes. `expectations` is a list of verifiable statements.

```json
{
  "id": 1,
  "prompt": "User's example prompt",
  "expected_output": "Description of expected result",
  "files": ["evals/files/sample1.pdf"],
  "expectations": [
    "The output includes X",
    "The skill used script Y"
  ]
}
```

A test that needs no input file can omit `files`.